Two data scientists share a research notebook. On one laptop, the run picks up the project's coding instructions and extra tool connections. On the other, it does not, even though the Python code is identical.

The difference comes from their Claude Code settings. Since claude-agent-sdk 0.2, the Claude Agent SDK loads user and project Claude Code settings by default, just like the interactive CLI. Those settings include CLAUDE.md, MCP servers and hooks, so whatever each person has configured comes along.

Passing an empty list as `setting_sources` in `ClaudeAgentOptions` keeps a run self-contained:

```python
from claude_agent_sdk import ClaudeAgentOptions

options = ClaudeAgentOptions(
    model="claude-opus-5-5",
    allowed_tools=["WebSearch"],
    setting_sources=[],
)
```

They pass these options to `query()` or to `ClaudeSDKClient`. With `setting_sources=[]` in place, neither person's user or project settings are loaded into the run.